Amara, an analytics engineer, is designing a warehouse table for her organization's requests for higher spending caps and needs to choose its columns.

The example 200 response of the Claude API's List Spend Limit Increase Requests endpoint, `GET /v1/organizations/spend_limit_increase_requests`, shows ten fields on a request object in the `data` array: `id`, `actor`, `created_at`, `period`, `resolution`, `resolved_at`, `resolved_by`, `spend_summary`, `status` and `type`. This excerpt omits the nested `actor`, `resolved_by` and `spend_summary` objects:

```json
{
  "id": "id",
  "created_at": "2019-12-27T18:11:19.117Z",
  "period": "daily",
  "resolution": {
    "type": "decision"
  },
  "resolved_at": "2019-12-27T18:11:19.117Z",
  "status": "approved",
  "type": "spend_limit_increase_request"
}
```

Amara can give `id`, the two timestamps, `period`, `status` and `type` plain columns. `resolution` is an object, as are the three omitted fields, so those four need flattening or a JSON column. Values such as `"daily"` and `"decision"` are examples from that one response.